When a coworking space cancels its subscription to a member-newsletter product, a cleanup job closes out the account. The developer wants that job to also sever the space's arrangement to pay for Claude usage, but the customer table has nothing that identifies it.

The missing value is `connection_id`. In Linked billing, a Claude Platform OAuth beta, a customer's approval creates a connection between their Claude organization and one of your user profiles. When your back end posts the authorization code to `https://auth.claude.com/v1/oauth/token`, the response includes that connection's ID. Write it to the customer's record at that moment, so that your back end can end the connection later.

The cleanup job can't key on the customer's organization from this response. The exchange doesn't tell you which Claude organization the person selected on the approval page.